**Worked Example: Three Data Requests to the Microsoft Dataverse Plugin**

Consider a user whose coding agent has the Microsoft Dataverse plugin, a Claude marketplace plugin for working with Microsoft Dataverse. The user has three jobs, each taken from the example prompts in the plugin's listing.

The first job is a query with three conditions, covering status, size, and timing:

```
Show me my open deals over $100K closing this quarter
```

Next comes an import that names a file type and a destination table:

```
Import this CSV into the contacts table
```

The last job is a bulk removal with a date cutoff:

```
Bulk delete activities older than 2024
```

None of these requests tells the agent which tool to use. According to the listing, tool selection is automatic and follows the nature of the task. Straightforward reads and writes go to MCP (Model Context Protocol). High-volume operations and analytics go to the Python SDK (software development kit). The Dataverse CLI (command-line interface) takes data-plane commands and MCP proxying, and the PAC CLI takes solution and tenant operations.

The same user could continue past data work in the same manner. Besides importing or generating data and querying and analyzing records, the listing says the plugin supports building tables and forms, deploying solutions across environments, and managing the tenant. It claims that all of this happens through natural language, from initial setup to production deployment, without switching among multiple tools and skills.